**Q: How did the assistant on Mintlify docs sites work? Could it cope with a question that had several parts?**

According to Anthropic's Mintlify case study, every Mintlify documentation site included an assistant built on Claude Opus 4.5. It answered natural language questions from documentation, code examples and live API schemas. It fetched those schemas through tool use, so its responses reflected the current state of each customer's product.

Multi-part questions were handled too. The case study's example is "How do I set up authentication with SSO and then customize the user profile page?" The Opus 4.5 assistant broke down compound questions of that kind, pulled from multiple documentation sections and returned a coherent step-by-step answer.